The SDK Secret of the Zoom Cobrowse SDK must stay server-side, a rule that the zoom-cobrowse-sdk skill in the partner-built Zoom plugin (anthropics/knowledge-work-plugins) flags as critical. The skill notes that developers often accidentally embed it in frontend code. The secret is for signing JWTs on the server and is never exposed, unlike the SDK Key, which is safe to expose and is embedded in the CDN URL.

```javascript
// ❌ WRONG - Secret exposed in frontend
const jwt = signJWT(payload, 'YOUR_SDK_SECRET');  // Security risk!

// ✅ CORRECT - Secret stays on server
const response = await fetch('/api/token', {
  method: 'POST',
  body: JSON.stringify({ role: 1, userId, userName })
});
const { token } = await response.json();
```